Writing code to hunt through a transcript and cut out old reasoning feels heavy to the developer of a song-lyric collaborator. Her app on Claude Sonnet 5.5 hit a 400, `Invalid signature in thinking block ... bound to a different conversation`, after an earlier verse was edited, and she wants another way out.

The Claude API offers `prefix_mismatch_behavior: "drop_block"` as an alternative recovery for this error. It works only with thinking on. It cannot be used with Claude Sonnet 5.5's `between_tools` mode, that model's setting for turning thinking off.

If her requests use `between_tools`, she needs strip-and-retry: remove the named thinking block and all later ones, or every thinking block when the history has `role: "system"` messages or two consecutive same-role messages, keeping text and tool calls. The lasting fix is an append-only transcript.